One user of a career-coaching app wants interview steps laid out clearly. Another types "no bullets, please." A third is upset about a rejection and wants to talk. The developer needs a single prompt rule for Claude Fable 5.1 that handles all three.

Claude Fable 5.1 uses bold, headers and lists less than earlier models did, so a rule that says when formatting is appropriate should replace any blanket ban. Anthropic's sample covers these cases:

```text
Use lists and bullet points when asked to, or when the content is multifaceted enough that they help with clarity. If the person explicitly requests minimal formatting, always format your responses without bullet points, headers, lists, or bold emphasis, as requested. In conversational, personal, or emotional exchanges, keep to plain prose.
```

Under this rule, the interview steps can become a list, the second user's request is always honored, and the personal conversation stays in plain prose.